The cost report at a translation agency lists "Acme", "ACME Ltd", and "acme" as three separate customers, because staff type the customer label by hand in Claude Desktop on 3P. Elena, the administrator, merges the rows in a spreadsheet every month.

Her label is a usage tag (beta), which an administrator defines in the `usageTags` setting and users fill in. Without the optional `values` field, users type any text. Adding `values` gives them a list to choose from:

```json
{
  "usageTags": [
    { "name": "client", "values": ["Acme", "Northwind"] }
  ]
}
```

A tag can have up to 1,000 values of up to 80 characters each. For the agency's 300 customers, Elena doesn't need to write JSON by hand: in Claude Desktop 20.10192.0 or later she can type the values in the in-app configuration window, one per line, or add them from a file with **Import CSV**.